Thirteen tool names beginning with `measurement_` account for more than half of a 24-tool list in the Claude marketplace on claude.com. The prefixed group runs from `measurement_list_accounts_and_partitions` to `measurement_create_media_plan`, while tools such as `prepare_data` and `load_workspace` fall among the 11 unprefixed ones. This tool list belongs to Funnel, the marketing analytics plugin for Claude.